Planning a helper for an import business, Ravi lists three functions to write: one for distances, one for temperatures, one for weights. He also considers code that guesses from keywords which function applies.

A single custom tool in the Claude Agent SDK can cover all three. A custom tool is a function Claude can call, and an enum parameter limits one argument to fixed values. Ravi defines `convert_units` with a `unit_type` enum of `length`, `temperature` and `weight`, plus `from_unit`, `to_unit` and `value`. In TypeScript:

```typescript
unit_type: z.enum(["length", "temperature", "weight"]).describe("Category of unit")
```

Python needs a full JSON Schema dict with an `"enum"` constraint. Prompts such as "Convert 100 kilometers to miles.", "What is 72°F in Celsius?" and "How many pounds is 5 kilograms?" can all go to the same tool, with Claude picking the unit type and units from the request.